**Q: Tool permissions for the Claude Cookbooks `model-check` command?**

The `allowed-tools` line in `.claude/commands/model-check.md`, in the anthropics/claude-cookbooks repository, names three Bash patterns, all for the GitHub CLI (`gh`):

```yaml
allowed-tools: Bash(gh pr comment:*),Bash(gh pr diff:*),Bash(gh pr view:*)
```

They cover `gh pr comment`, `gh pr diff` and `gh pr view`. No other pattern appears on that line. All three are pull request subcommands, which fits the job: `model-check` validates Claude model usage in a pull request's changed files against the current public models. `Bash(gh pr comment:*)` matches the last step, where Claude posts its findings as a comment on the pull request.